**Request, print, check, collect: one pass of an async tool loop**

Four things happen each time Anthropic's Python example for Claude async tools goes around. It requests a response with the current `tools` list and `messages` history, using `model="claude-opus-5-6"` and `max_tokens=1024`. Any `text` blocks are then printed. The response's `stop_reason` is checked next. Last, the tool calls are pulled out so the program can choose what to do:

```python
calls = [block for block in response.content if block.type == "tool_use"]
```

The request method is `client.messages.create` of the Messages API, and the four steps sit inside `while True` in a function named `run_loop`.